The holiday gift-finder that a toy retailer ran in December is over, and an engineer plans to switch off its Claude project area from Python, assuming she can switch it back on next winter.

The operation is archiving a workspace through the Admin API, and her assumption is wrong: archiving can't be undone. Within seconds, it archives every Developer API key created for that workspace, so she should first check that no live service still uses one. Keys scoped to the organization can no longer act in the workspace either. Historical data is kept for reporting.

With Admin API credentials, such as an Admin API key in `ANTHROPIC_API_KEY`, the Python SDK call is:

```python
import anthropic

client = anthropic.Anthropic()

workspace = client.organization.workspaces.archive("wrkspc_01JwQvzr7rXLA5AGx3HKfFUJ")

print(f"id: {workspace.id}")
print(f"archived_at: {workspace.archived_at}")
```

The returned workspace includes `id` and `archived_at`.